**`unsupported_request_behavior` and conversations the API can't store**

`unsupported_request_behavior` is chosen when you create the SDK thread helper for message threads, a Claude API beta. Set to `continue_unthreaded` (Python spelling), it has the helper send the conversation without `thread` when a continue request still returns 404 right after a replay. That pattern suggests the API might be unable to store the conversation, a very large one for example. Without the setting, the helper replays on every turn.